The 2026 State of AI Agents Report, published on claude.com, shows four functional areas that respondents less often expected to see the biggest impact from AI agents over the next 12 months. Finance and accounting was named by 41% of respondents, HR (human resources) and recruiting by 39%, education and training by 36%, and legal and compliance by 20%.